**Q: If my usage credits hit zero halfway through a fast mode session in Claude Code, does my work stop? Is there a waiting period like with rate limits?**

Your work continues, and there is no cooldown. On subscription plans, fast mode bills to usage credits only. When those credits run out mid-session, Claude Code retries each rejected fast mode request at standard speed and standard pricing. That differs from hitting the fast mode rate limit, which does start a cooldown.

What you see depends on the session. An interactive session shows "Fast mode disabled · Out of usage credits" and turns fast mode off. In non-interactive mode with `--output-format stream-json`, and through the Agent SDK, the same text arrives on the message stream and fast mode stays on.